**Relative or absolute path when registering my channel server with Claude Code?**

That depends on which MCP config holds the entry. A channel is an MCP server that pushes events into a Claude Code session, and registering it in the MCP config tells Claude Code how to start it. In a project-level `.mcp.json` in the same directory as the server file, use a relative path:

```json
{
  "mcpServers": {
    "webhook": { "command": "bun", "args": ["./webhook.ts"] }
  }
}
```

In user-level config at `~/.claude.json`, give the full absolute path instead, so the server can be found from any project. Channels are in research preview, and Team and Enterprise organizations must explicitly enable them.